To connect Claude Code to SingleStore through the hosted MCP, the official SingleStore plugin provides a dedicated slash command. It verifies OAuth sign-in, selects an organization and reports capabilities as part of making the connection. The plugin comes from SingleStore and is listed in the Claude plugin marketplace, and the command that does this work is:

```
/singlestore-setup
```